# Decision Guide: Which Command Can Run After Preflight?

The `modernize-preflight` command of the code-modernization plugin writes `analysis/$system/PREFLIGHT.md`. The file opens with the Answers section (the person's replies to five questions) and the Check 6 scope finding, which downstream commands, `brief` above all, read. A table follows with one row per check (✅ / ⚠️ / ❌, findings, fixes), then a Ready / Ready-with-gaps / Not ready verdict per command. Check 1 detects the stack, Check 2 covers analysis tooling, and Check 3 proves the build toolchain.

- **`assess`, `map`, `extract-rules`:** Checks 1–2 mostly green and few missing includes.
- **`brief`:** no tooling, only the discovery artifacts, plus `DELTA_CATALOG.md` for a same-stack uplift.
- **`transform`, `reimagine`:** also Check 3 green for the target stack. A red legacy toolchain is only Ready-with-gaps, as equivalence falls back to recorded traces instead of dual execution.
- **`harden`:** Check 2 plus any stack-specific SAST tooling found.
- **`uplift`:** Check 3 green for the target version. A version bump adds three questions:
  - Is the source runtime present? With both, a true dual run is possible; target-only degrades equivalence to recorded outputs.
  - Is the migration tool (`upgrade-assistant`, OpenRewrite, `pyupgrade`, `ng`) installed? If not, the verdict is Ready-with-gaps and the delta catalog is Claude-derived only.
  - Did Check 6 find inbound consumers? That is Ready-with-gaps too, and the gap that matters most: `brief` must give each shared node an explicit transition decision, and `uplift` will not migrate one in place without it.

The table is also printed in the session, which ends with the single most important fix if anything is red and the next step, `/code-modernization:modernize-assess $system`.